**Questions and answers on reading Claude cost and speed experiments**

*Can an automated search come back empty?*
Yes. The Claude API skill's `hillclimb` command, which tries configuration changes against an evaluation set, kept nothing in Anthropic's second search on the tau2-bench retail benchmark. The start was Claude Sonnet 5 at default effort with prompt caching on, passing 79.5% of held-out tasks at $0.062 USD each. The score floor was 45 of 57 tasks, or 78.9%, and the cost gate asked for a 15% saving. Candidates using `low` effort, two prompt edits, and both together all landed at 77.2% and saved 10% to 14%, failing both tests.

*What did the searching cost?*
That second search consumed $120 USD over about 19 evaluation runs. The first, which went from Claude Opus 5 to Claude Sonnet 5, spent $179 USD on evaluation and a further $228 USD on its own tokens.

*Why rerun a winner?*
A two-run score can be luck. An accuracy edit in the second search showed 79.8% on two runs, fell to 73.7% on three fresh runs, and was reverted. An edit in the first search, on Claude Sonnet 5 at `low`, slid from 79.8% to 74.3%. Unchanged starting configurations varied by up to 5 of 57 tasks.

*Is an average saving enough evidence?*
An average can rest on an outlier. On Anthropic's internal physics set of 70 problems, a single Claude Opus 5.5 agent was given a "time matters" sentence and an elapsed-time clock, and its average time dropped 14%. The entire drop traced to one problem, where the unmodified agent spent roughly half an hour per attempt running code. On the remaining problems, average time was about the same with or without the changes.